**Q: My understanding is that showing users what Claude is doing mid-task means exposing its reasoning as well. We'd like a clean activity feed for a Claude Sonnet 5.5 agent. Are we stuck?**

No. The progress updates feature on Claude Platform lets an application show the short notes Claude writes between tool calls and keep its reasoning hidden.

Set `display: "updates"` and send the `thinking-display-updates-2026-08-18` beta header. Every `thinking` block with text is then a progress update, so you can render those and show nothing for empty blocks. Claude Sonnet 5.5 also offers `type: "between_tools"`, which gives the same guarantee without the beta and produces no reasoning blocks.

Avoid `display: "summarized"` for this feed. Updates have text under that value, but nothing distinguishes them from reasoning.